**Scaling chunk contextualization from one example to a full dataset**

Asking Claude to describe a single chunk's place in its document is one API call; a retrieval system needs that description for every chunk it ingests. The Claude Cookbook contextual retrieval guide of September 13, 2024 solves this by building the step into data loading, so each chunk receives its generated context automatically before embedding. Starting from the guide's basic `VectorDB`, the Python class that adds this ingestion-time behavior is `ContextualVectorDB`.